**Confirming that a telemetry destination was deleted**

Deleting one of an organization's telemetry destinations is logged in the activity feed of Anthropic's Compliance API, with the destination named in `telemetry_destination_id`. Deletion has its own record, distinct from `platform_telemetry_destination_auto_disabled`, which covers a destination that was disabled after failed deliveries. In the response of `GET /v1/compliance/activities`, the deletion carries the type `platform_telemetry_destination_deleted`.